**`connector_unavailable`**

`connector_unavailable` is an error code that the Claude Platform's beta Connectors API returns with HTTP status 400. It means the connector cannot be enabled for the organization, whether through the API or in claude.ai. Two example causes are that the connector directory no longer lists the connector, or that the directory does not offer it to the organization. The API reference advises denying the Connector Request so that the members waiting on it are answered.

```json
{"error_code": "connector_unavailable"}
```